Responding to proposals, writing functional and technical specs for what will be built, and building applications or mobile applications are three tasks that PwC carries out frequently, according to partner Ussama Baggili. He told Anthropic that these three tasks form a simulated day in the life, and that simulation is what participants work through in the firm's internal training on Claude Code.